**Reusing the injected environment variables through a library**

The variables `AZURE_FEDERATED_TOKEN_FILE`, `AZURE_CLIENT_ID` and `AZURE_TENANT_ID` that an AKS (Azure Kubernetes Service) pod receives under Entra Workload Identity do not have to be read by your own code. If the Azure Identity client library is already part of the workload, it picks them up and handles the Entra exchange. Request the scope `api://<APP_ID>/.default` for the Claude API audience from `DefaultAzureCredential`, then feed the result to the Anthropic SDK's `identity_token_provider` (Python) or its equivalent, such as `identityTokenProvider` in TypeScript.